A user in Claude chat or Cowork may find that Claude asks for confirmation every time it sends an Outlook email or a Teams message, with Always allow unavailable. If the user's Team or Enterprise organization added the Microsoft 365 connector before November 9, 2026, the cause is a default restriction that covers 11 of the connector's write tools. It is scheduled for removal by Anthropic on or after December 9, 2026, although that removal doesn't extend to organizations with HIPAA enabled.